Suppose a stack trace arrives that touches code a thread is already working on: Claude can pass it to that thread. A new bug report or task list can instead get a fresh thread for each piece of work, and a quick question is answered on the spot. You get this routing by pasting everything into the project conversation of Claude Code Projects, which Pro, Max, Ultra, Team, and Enterprise plans have in public beta.